Vertiso Memory is a plugin listed in the Claude marketplace on claude.com. Its listing describes it as a portable, user-owned memory layer for AI agents and gives it the tagline "Portable, durable memory for every AI agent you use." The description stresses two qualities: the memory can be carried from one agent to another, and it belongs to the user.